Solar-farm monitoring workloads at an energy startup already get their identities from cloud IAM. An engineer linking Claude to the private inverter-telemetry service would rather not copy static secrets from a web page, though she also wants a throwaway trial on her laptop.

MCP tunnels on Claude Platform (research preview) reach private Model Context Protocol (MCP) servers, and their setup can authenticate in two ways. Programmatic access goes through Workload Identity Federation, where the deployed tunnel components mint short-lived API tokens from your identity provider. Pick it when an OIDC identity provider is available, such as cloud IAM, a Kubernetes cluster or SPIFFE. Manual credentials, meaning a tunnel token from the Claude Console and a server certificate signed by a CA registered there, suit teams with no such provider and anyone who is testing.

She uses programmatic access in production and manual credentials for the laptop trial.